**Making a field required after the conversation has started**

Suppose `db_query` originally needed only `sql`, and the backend now also demands `schema`. Append a system message with the revised tool under the same name. The Claude Messages API applies the new version from there on, and upgrading a server tool's version works the same way. If a timeout makes the client send this message again, the identical copy has no effect. The mechanism is `tool_definition`, in beta with the `inline-tools-2026-09-15` header.

```json
{
  "role": "system",
  "content": [
    {
      "type": "tool_addition",
      "tool": {
        "type": "tool_definition",
        "definition": {
          "name": "db_query",
          "description": "Run a read-only SQL query against the analytics database.",
          "input_schema": {
            "type": "object",
            "properties": {
              "sql": { "type": "string" },
              "schema": { "type": "string" }
            },
            "required": ["sql", "schema"]
          }
        }
      }
    }
  ]
}
```